A recruiting tool scores thirty candidate essays against one long rubric, launching all thirty calls in the same instant for speed. The rubric is marked for reuse, yet the batch shows no savings.

Timing explains it. With prompt caching on the Claude API, a cache entry, the stored prefix that later requests can read, becomes available only after the first response starts. Requests fired together find nothing to read. The order that gets cache hits is:

1. Send one request containing the rubric, with `cache_control` on the rubric block, the last block that stays the same.
2. Wait for that first response.
3. Send the other twenty-nine in parallel.

A nonzero `cache_read_input_tokens` in the `usage` of the later responses confirms that they read the cached rubric.